**Q: I'm adding a skill to Anthropic's small-business plugin and it produces an HTML report. Can I just choose colors that suit my skill?**

No. The small-business plugin, in the GitHub repository anthropics/knowledge-work-plugins, has one visual system that all of its skills share. It is defined in `small-business/shared/artifact-style.md` and is called "the house look." An artifact here means an HTML page that a skill renders for the business owner, such as a dashboard or checklist. The file tells skills to read it before building any HTML artifact and says plainly not to invent a new palette per skill. The aim is that every page, whichever skill produced it, reads as the same product.